# Reference card: what a federation rule contains (Claude API Workload Identity Federation)

A federation rule (`fdrl_...`) is configured in the Claude Console and binds a federation issuer, meaning a registered identity provider, to a service account. It reads as: "when a JWT from issuer X has claims that look like Y, mint a token for service account Z with scope S." It has three parts.

## Match

| Matcher | What it tests |
|---|---|
| `subject_prefix` | An exact match, such as `system:serviceaccount:prod:worker`, or a prefix match when it ends in `*` |
| `audience` | An exact audience value |
| `claims` | A map of exact claim values |
| `condition` | A Common Expression Language (CEL) expression for complex logic |

Any combination is allowed, subject to two constraints. One or more of `subject_prefix`, `claims` and `condition` must be set. Anthropic accepts the JWT only if all the configured matchers pass, so each added matcher can only narrow the rule.

## Target

The target is the service account (`svac_...`) that a matched JWT maps to.

## Authorization

| Setting | Default | Notes |
|---|---|---|
| `scope` | `workspace:developer` | OAuth scope on the minted token; the default equals the access of a workspace API key |
| `token_lifetime_seconds` | 3,600 | Minimum 60, maximum 86,400 |

In everyday units, the lifetime runs from one minute to 24 hours and defaults to one hour.

The scope is not always yours to choose. Some products lock it when a rule is created from their flow. The create-tunnel modal for MCP tunnels is one case: the rules it creates are scoped to `workspace:manage_tunnels`.